**Q: I just finished an analysis in Excel and need slides for our quarterly business review. Can Claude get it into our company template without my retyping numbers?**

Yes. Claude in Microsoft 365 can carry the Excel analysis over to PowerPoint and build a deck in the template you name. Try a request like this:

```text
Take the analysis I just did in Excel and turn it into a three-slide deck for the QBR, using our deck template.
```

The deck is built in your slide master, and its charts are native and editable, holding the updated numbers from Excel. The same move works for other audiences, for instance "Turn this into the steering-committee deck in the client template."